Keeping one schema fixed across many calls pays off in speed on Claude Mythos 5.2 and the other Claude 5.5 and earlier models. A service that classifies tickets all day with an unchanged structured outputs schema waits for compilation on its first call, and the calls after it run much faster. If the schema goes unused for more than 24 hours, its compiled grammar is no longer within the cache period. The Claude API feature responsible is automatic caching of compiled grammars.